# Working backward from the text Claude reads

Suppose Claude, using the Claude API's browser use tool (`browser_toolset_20260801`), receives this after calling `list_tabs`:

```text
Available tabs:
  • tab_id tab-1: "Documentation" (https://example.com/docs)
  • tab_id tab-2: "Pricing" (https://example.com/pricing) (current)
```

The application wrote none of this wording. It returned a `browser_state` content block, its structured report of open tabs, and the API produced the lines. Each part traces back to a field.

**The layout.** A header of `Available tabs:` is followed by one line per entry in `tabs`, indented two spaces. Only the active tab's line ends in `(current)`, so `tab-2` carried `"active": true`. Had `tabs` been empty, the whole text would be `No tabs available`.

**The quoted titles.** When rendering a `title`, the API escapes double quotes and backslashes. The application sends titles unescaped, because a pre-escaped one arrives double-escaped. A download entry's `url`, `path` and `error` are quoted and escaped the same way. These values are still untrusted, and truncating or dropping a suspicious title remains worthwhile.

**The addresses in parentheses.** A tab's `url` is printed verbatim. Since pages supply these addresses, they can carry prompt injection, and the application should sanitize them before populating `tabs`.

The same reasoning explains a second message:

```text
Created new tab with tab_id: tab-3, URL: about:blank. It is now the current tab.
```

This answers `new_tab`, and both values come from the entry marked active. The application reported the URL at which the tab was opened, not one it redirected to afterward. If `tab-3` later navigates elsewhere, subsequent results list the address it has at that time.